A user asks, "Which file holds the config?" while a job on another system is still in progress. Claude Sonnet 5.6 on the Messages API can respond to that message, call a different tool of yours, or report on what is happening, all before the job has produced its output. That freedom comes from running the job as an async tool call, meaning your application answered the call right away and sends the outcome later. Only select models support it.